**Preparing unattended Claude Code sessions for login expiry**

Before leaving Claude Code to work with nobody watching, renew the claude.ai login ahead of its end date with `/login`. An expiry in the middle of unattended work affects two features. Progress halts in a background session in agent view, except when that session can use a different credential. The other affected feature is Remote Control, where the session may become unusable until a fresh sign-in happens.